Claude Motion saves every animation a user creates in the **Artifacts** tab. Each animation is an artifact made from the Motion template, so the tab holds it whether it began with a request in a chat or from a template in the tab itself. Claude Motion is a beta feature for Team and Enterprise plans that turns content into short animations.